Step 3 of Anthropic's clinical-trial-protocol skill, in the anthropics/healthcare repository, lists two files as not updated yet. `waypoints/intervention_metadata.json` will be updated after Step 4 completes. `waypoints/02_protocol_draft.md` will be created by Step 4's concatenation. The files that Step 3 does touch are `waypoints/03_protocol_intervention.md`, which it creates, and `waypoints/02_protocol_metadata.json`, which it updates to mark the step complete.